**Context editing and prompt cache invalidation**

Context editing, the beta Claude API feature that prunes stale conversation content, interacts with prompt caching, which reuses tokens from earlier turns. Every clear invalidates the prompt cache from the edited point forward. For that reason the `clear_tool_uses` trigger, the token threshold at which older tool results get cleared, should be set high enough that clears stay infrequent. The Claude Cookbook's cost optimization notebook (August 9, 2026) used a trigger of 150K tokens.